**Two AWS routes to Claude token counting, one signing scheme**

Counting Claude tokens on AWS can go through Amazon Bedrock or through Claude Platform on AWS, and both routes authenticate the beta count_tokens request with AWS SigV4 signing. What changes is the service being signed for. A request bound for Claude Platform on AWS names `aws-external-anthropic`, and Anthropic's example for it also includes an `anthropic-workspace-id` header. A request bound for Amazon Bedrock names `bedrock-mantle`, and its example has no workspace header. The curl signing values are:

```text
Claude Platform on AWS   aws:amz:$AWS_REGION:aws-external-anthropic
Amazon Bedrock           aws:amz:$AWS_REGION:bedrock-mantle
```